**Drafts that arrive around 80% complete**

Around 80% of the way there is how far drafts get, in the company's own voice, at one media agency profiled by Anthropic. Two preloaded inputs account for it: the corporate style guide and the individual writing style of each employee. Global CEO Dan Gilbert called the result a real quality lift, most of all for staff whose core job isn't writing. The agency is Brainlabs, and the product holding those inputs is Claude Cowork.